**Q: I'm new to Claude Tag and just opened a direct message with it. Should I begin each message with @Claude so it knows I'm talking to it?**

You don't need to. In a one-to-one DM with Claude Tag, Claude always replies without an @-mention, because every message in that conversation is already addressed to Claude. Type your request and send it.

This rule covers one-to-one DMs only. In a group DM that includes Claude, an untagged top-level message gets a reply only sometimes. The same is true of an untagged top-level message in a channel under the default **How Claude participates** setting, where adding `@Claude` is what guarantees a reply.